`evaluation/compiled/` is the cache directory for compiled rulesets in the Claude Cookbook notebook "Content policy enforcement with Claude". Each domain's ruleset is stored there as `<name>.json`, so re-runs load it instead of recompiling the policy. The exception is `ad_creatives`, which uses `golden`, the hand-written ruleset. The Python function `rules_for` makes the choice.

```python
CACHE = pathlib.Path("evaluation/compiled")
CACHE.mkdir(parents=True, exist_ok=True)

def rules_for(name, dom):
    if name == "ad_creatives":
        return golden
    cache = CACHE / f"{name}.json"
    if cache.exists():
        return json.loads(cache.read_text())
    doc, attempts_ = compile_policies(dom["policies"], dom["schema"], dom["context"])
    cache.write_text(json.dumps(doc, indent=2))
    return doc
```